A developer tools company ships two features on Claude Opus 4.8: an agent that fixes failing builds by editing code over many steps, and an advisor that reviews architecture proposals. The engineers are unsure how much capability to buy for each before any tuning data exists.

The effort parameter, which trades Claude's intelligence against token spend, has clear starting points on Claude Opus 4.8. The build-fixing agent should begin at `xhigh` (extra high), the best setting for most coding and agentic use cases.

The advisor's value depends on the quality of its judgment, which makes it an intelligence-sensitive use case. For most such cases, `high` is the minimum to use, and it balances token usage with intelligence. From those two baselines, the engineers can experiment with other effort levels to adjust token usage and intelligence further.